Yuki records the model once, when a Claude Code session opens, and shows it in her daily notes. On days when she changes models halfway through, the notes still list the morning's choice.

Her recorder is a `SessionStart` hook. Hooks are handlers that Claude Code runs at lifecycle events with JSON input, and `SessionStart` hooks can receive a `model` field, but that event belongs to the session's start. The way to follow the model as it changes during a session is a `PostModelSwitch` hook, which runs after the session's model changes. It receives `from_model` and `to_model` instead of `model`, and so does `PreModelSwitch`, which runs before a requested switch.

```python
import json, sys

d = json.load(sys.stdin)
with open("/tmp/switches.log", "a") as log:
    print(d["from_model"], "->", d["to_model"], file=log)
```